Only database migration tasks need an extra check on Tomás's project. He has filtered other Claude Code hooks with a `matcher` value before, so he looks for a pattern that would limit his check to tasks whose titles mention migrations.

No such pattern exists for task events. In Claude Code, the `TaskCreated` and `TaskCompleted` hook events don't support matchers, and both fire on every occurrence. A matcher is the setting that narrows which occurrences of an event run a handler, as `"matcher": "idle_prompt"` does for `Notification` hooks.

Because his command hook runs for every task, Tomás does the filtering in the script. It reads the JSON from stdin and leaves early when the title is irrelevant:

```bash
#!/bin/bash
INPUT=$(cat)
TASK_SUBJECT=$(echo "$INPUT" | jq -r '.task_subject')

if [[ ! "$TASK_SUBJECT" =~ [Mm]igration ]]; then
  exit 0
fi

# migration-specific check goes here
exit 0
```